# How to prepare self-managed SSH hosts for Claude Desktop v7.37095.0

Claude Desktop can run Code sessions on a remote machine over SSH. Each release names the Claude Code version and the SSH helper version that those hosts need. These steps follow the release of 2026-11-24 and applied to administrators who install either component on SSH hosts themselves or serve it from their own mirror.

**1. Stage Claude Code 2.1.331.** v7.37095.0 bundled Claude Code 2.1.331 and made that the version SSH hosts need.

**2. Stage the helper.** The required SSH helper version changed to `edb2ad3a106edb03d3c0ac4bde42f95ac690d975`.

**3. Finish both before computers update.** Until the new versions were in place, updated computers might not start or reach SSH sessions on those hosts.

**4. Read the version from a script.** The release added a one-line file that holds each release's bundled Claude Code version, covering releases from 6.28899.2 on:

```bash
DESKTOP_VERSION="7.37095.0"
curl "https://downloads.claude.ai/releases/win32/x64/${DESKTOP_VERSION}/claude_code_version"
```

The path contains `win32/x64`, but every platform's file says the same thing.

**5. Check custom launchers in third-party (3P) deployments.** Claude Code 2.1.331 introduced the `/ship` and `/steward` commands. The app keeps them off by setting the environment variable `CLAUDE_CODE_DISABLE_SHIP`, which v7.37095.0 added. If your own launcher starts Claude Code and clears or filters the environment, make it export the variable after that step:

```bash
# The launcher clears or filters the environment first, then runs this line:
export CLAUDE_CODE_DISABLE_SHIP=1
```